A developer at a furniture retailer is picking a model for a product-description generator. The company's Claude organization already runs under an arrangement where request data isn't kept, and the developer assumes that trying the newer model only takes a change of model ID.

Claude Fable 5 (`claude-fable-5`) carries a model-specific condition that rules this out. It requires 30-day data retention, and it is not available under zero data retention, the arrangement in which data is not retained. The requirement has applied since the model launched on June 9, 2026.

Retention is therefore something to settle before any prompt testing starts. If the generator's traffic stays under zero data retention, Claude Fable 5 is not an option for it, and the developer needs a different model. Using Claude Fable 5 means accepting the 30-day retention period.